The MCP Registry, the official registry of Model Context Protocol (MCP) servers at `registry.modelcontextprotocol.io`, is currently in preview. It has not reached general availability, and until it does, breaking changes or data resets may occur. Anyone who encounters a problem with the registry during the preview is asked to report it on GitHub, at https://github.com/modelcontextprotocol/registry/issues.